**Q: Our chunked-upload demo on Zoom Scribe went well, so we plan to ship the same design for continuous live transcription inside meetings. That should be fine for production, shouldn't it?**

The Scribe skill in the partner-built Zoom plugin (`anthropics/knowledge-work-plugins`) advises against it. What you built is pseudo-streaming over file uploads, and the skill warns that this is not the preferred production design for live audio capture. It says to use the pattern only when a lightweight browser demo or a rough incremental transcript is acceptable, and to avoid it when you need stable low-latency live transcription, lower overhead, or stronger continuity across utterances. For true live media streams, low-latency server ingest, or continuous in-meeting audio, which is your case, the skill says to use `rtms`.